The header of the working chronology, the default output of the chronology skill in Anthropic's claude-for-legal litigation-legal plugin, records how the timeline was built:

```markdown
**Matter:** [slug]
**Mode:** matter | documents
**Built:** [YYYY-MM-DD]
**Sources:** [N] documents across [source types]
**Entries:** [N] ([N] 🔴 / [N] 🟡 / [N] ⚪)
**Pivot fact:** [one sentence]
**Privilege posture:** A-cleared | B-mixed | C-aborted
**Flagged entries:** [N] 🔒 *(only present when posture == B-mixed)*
```

Entry counts are broken out by significance tag: Key, Relevant and Background. The final line, counting entries flagged for privilege, is included only when the privilege posture is B-mixed.